**Provider setup for `anthropic_beta_claude_tag_*`**

`anthropic_beta_claude_tag_*` names the Anthropic Terraform provider's resources for Claude Tag in Slack, which apply to a Claude Enterprise organization and call a beta API. Their credential is an Enterprise Admin API key, not the credentials that the provider's other resources accept. Place them in a separate configuration, or give them a dedicated provider block, pinned to the Claude Enterprise organization. When other provider blocks live in the same configuration, each needs `profile` set; without it, they can pick up the Enterprise Admin API key from `ANTHROPIC_API_KEY`.